**Q: We already stream Zoom meetings with RTMS and now want Video SDK sessions. Is it the same kind of Zoom app, and do we need a new streaming protocol?**

The app type changes, but the protocol does not. The Zoom plugin for Claude states that RTMS, Zoom's media streaming over WebSockets, uses a General App (OAuth) for Meetings and for Webinars. For Video SDK it uses a Video SDK App (SDK Key/Secret). Once you have connected, the protocol is identical for all three products. The other differences come before that point: Video SDK sends the webhook `session.rtms_started` rather than `meeting.rtms_started`, and its payload identifies the session with `session_id` rather than `meeting_uuid`.